A skill name can clash with an organization skill that the Claude Plugins API does not list. If a Claude Enterprise organization uploads a version that adds a skill under such a name, and the Plugin sits in the organization's library marketplace, Create Plugin Version refuses the upload. Reading `details.skill_name` reveals which name caused the conflict. The refusal arrives with HTTP status 409 and the `error_code` value `skill_name_taken`.